**Surely Text Completions is still in the Python SDK, just deprecated?**

*It has been marked old for ages and our batch job still calls it on `anthropic` 0.x.*

It was deprecated surface, and 1.x removed it. The Text Completions API is gone from the `anthropic` Python SDK 1.x, so your job's call has to change as part of the upgrade.

Four strings reveal code that still depends on it: `completions.create`, `HUMAN_PROMPT`, `AI_PROMPT` and `max_tokens_to_sample`. Search for each one literally:

```bash
rg -n -F "completions.create"
rg -n -F "HUMAN_PROMPT"
rg -n -F "AI_PROMPT"
rg -n -F "max_tokens_to_sample"
```

Check that each hit involves the Anthropic SDK before editing it, and include tests, README snippets and notebooks that fall inside the upgrade's scope.